**`slack_channel` in the `sources` schema**

`slack_channel` is one of the settings levels in the `sources` schema of the Terraform resource `anthropic_beta_claude_tag_slack_workspace`, where `sources` reports the level each setting comes from. It appears under `sources.enabled`, `sources.environment_id` and `sources.guest_policy`. In each place it exposes `slack_channel_id`, a read-only string holding the channel's identifier, which starts with `slch_`. The resource belongs to the Anthropic Terraform provider.

```text
sources.enabled.slack_channel.slack_channel_id
sources.environment_id.slack_channel.slack_channel_id
sources.guest_policy.slack_channel.slack_channel_id
```